**Q: Suppose the API discards a thinking block from turn six of a long Claude chat. How much of my cache is gone?**

A: The loss starts at that block. When the Claude API drops a thinking block that isn't preserved on a request, the cached prefix for that request changes from the dropped block's position onward. Only the messages cache is invalidated; cached tool definitions and the cached system prompt stay valid. In your example, the prefix differs from the turn-six block through the end of the conversation. Thinking blocks that the receiving model can read don't cause this, provided you pass them back unchanged. Returning those blocks exactly as you received them keeps the prompt cache intact from turn to turn.